# Postmortem (illustrative): two wrong assumptions about task budgets

**Background.** A team ran a log-analysis agent on Claude Sonnet 5.5 through the Messages API on the Claude API, using the Python SDK. Each job carried a task budget, the beta feature that tells the model how many tokens it has for a whole agentic loop:

```python
client = anthropic.Anthropic()

with client.beta.messages.stream(
    model="claude-sonnet-5-5",
    max_tokens=128000,
    output_config={"task_budget": {"type": "tokens", "total": 40000}},
    messages=[{"role": "user", "content": "Find the cause of last night's failed builds."}],
    betas=["task-budgets-2026-03-13"],
) as stream:
    response = stream.get_final_message()
```

The request itself was correct. It nested `task_budget` under `output_config` and sent `task-budgets-2026-03-13`, the single beta header that the feature requires while it remains in beta on select models.

**Assumption 1: the API halts the model at 40,000 tokens.** One job finished above that figure, and the team first filed it as a defect. The setting is advisory, and the API does not stop Claude at the budget. Claude Sonnet 5.5 might occasionally exceed it when interrupting an action would be more disruptive than completing it. The enforced limit is `max_tokens`, which caps each individual request and truncates the response with `stop_reason: "max_tokens"`.

**Assumption 2: the setting follows the agent to Claude Managed Agents.** The team's port plan listed the task budget as something to carry over. Task budgets are not available in Managed Agents, where session budgets are the feature for capping spend.

**Actions.**
- Keep the task budget as a pacing target on Messages API jobs.
- Choose `max_tokens` deliberately as the per-request ceiling.
- Replace the task budget item in the Managed Agents plan with a session budget, whose amount is in cents ("500" is $5).